Dolores administers IT for a county permitting office. She created an app with her agency's sign-in provider so inspectors could reach the permit database from Claude Desktop, and now the provider wants to know where to send people after they log in.

In Claude for Government, a connector links Claude to a service's MCP server, and the **OAuth (pre-registered app)** authentication option has each member sign in through an app registered ahead of time. That registration must list Claude Desktop's redirect URI:

```
http://127.0.0.1:53280/callback
```

Dolores adds it exactly as shown. Had her registration used a different port, she would set **Callback port** in the connector wizard to that port. Had it used `localhost`, she would set **Callback host** to match.